`design-space-explore` is the skill in Anthropic's Claude for Manufacturing plugin that generates CAD variants. It needs a live CAD connection: either Autodesk Fusion on the desktop or a CAD system connected through the `custom-connector` skill. It has no fallback. The plugin's README says no MCP exists for SolidWorks, Creo, NX or Inventor, so a shop running one of those has no path to this skill. Its partner skill, `trade-study-report`, is unaffected, because it reads a variant manifest that a person can fill in by hand.